After weeks spent making sure every agent can prove who it is, a platform lead wonders whether the security work on her customer support agents is finished. According to Anthropic's guide "Zero Trust for AI agents", it is not, because even perfectly authenticated agents cause damage when they are granted excessive permissions. Authentication establishes which agent is calling. A separate authorization layer decides what that agent may reach, and its job is to enforce Least Agency, which means that agents receive only the access required for their specific function. For the platform lead, the next step is to look at what each support agent exists to do and limit its access to that. The guide treats this under access control and privilege management, which covers permission models, privilege scoping and resource boundaries.